Marcus inherited a half-finished Zoom recorder whose setup calls are scattered across three files. He wants one function that begins capturing a shared screen with the steps in a known order.

The partner-built Zoom plugin in Anthropic's knowledge-work-plugins repository offers such a function, `startShareCapture()`, in its Windows Meeting SDK example. It starts raw recording first, since raw data access requires it. Next it creates the renderer with the delegate that receives frames. It then looks up the sharing user with the helper `getSharingUserId()`, stopping if the ID is 0, and finally subscribes. Each SDK call's `SDKError` result is compared with `SDKERR_SUCCESS`. With logging removed, the sequence reads:

```cpp
SDKError err = g_recordController->StartRawRecording();
if (err != SDKERR_SUCCESS) return;

err = createRenderer(&g_shareRenderer, g_shareDelegate);
if (err != SDKERR_SUCCESS) return;

unsigned int userId = getSharingUserId();
if (userId == 0) return;

err = g_shareRenderer->subscribe(userId, RAW_DATA_TYPE_SHARE);
```